**The error "Missing required prompt variable"**

A `ValueError` that begins with `Missing required prompt variable:` means a prompt template asked for a value it did not receive. In the Python code of the Claude Cookbook orchestrator-workers recipe (December 19, 2024), prompts stay flexible because values like `task` and `context` are inserted at runtime through `template.format(**kwargs)`. That call raises `KeyError` for an absent variable, and the `_format_prompt` method converts it.

```python
orchestrator_input = self._format_prompt(self.orchestrator_prompt, task=task, **context)
```